**Q: Can a single Anthropic Admin API key serve as our common credential for Claude Platform on AWS and Claude Models on Google Cloud (Anthropic managed)?**

It works on neither, so plan for each cloud's own credentials. With Claude Platform on AWS, requests travel through Amazon's gateway and are signed with your AWS credentials. Admin API keys (`sk-ant-admin...`) aren't accepted there, and OAuth tokens aren't either. With Claude Models on Google Cloud (Anthropic managed), Admin API keys also don't work, and most Admin API endpoints aren't offered at all. The ones for usage and cost (the beta usage and cost analytics endpoints and the legacy usage report) are called with Google Cloud credentials through the organization-level base URL.